For a weekly capacity email, a developer at a furniture-assembly help service writes a short HTTP script and wonders how large a page size would capture all of the organization's throttles in one call. With Claude's Rate Limits API, the answer is to send no page size. When `limit` is left out, the response holds every remaining entry and `next_page` comes back as `null`.

The organization list endpoint and the workspace list endpoint behave alike here. Each accepts two optional query parameters, `limit` and `page`, and each response includes a `next_page` field. When `limit` is given, its range is 1 to 1,000, so an arbitrary large number such as 5,000 falls outside it. A cursor appears in `next_page` when `limit` cuts the list short. Both endpoints belong to the Admin API and need its credentials.